`anthropic::Result<()>` is the return type of `main` in the basic example for the Anthropic Rust SDK (beta). With that signature, the `?` operator can follow both the client construction and the awaited Claude API call. The `#[tokio::main]` attribute marks the async `main`, and `message.text()` supplies the reply that gets printed.

```rust
use anthropic::{
    Client,
    types::messages::{MessageCreateParams, MessageParam, Model},
};

#[tokio::main]
async fn main() -> anthropic::Result<()> {
    let client = Client::from_env()?;

    let params = MessageCreateParams::builder()
        .model(Model::ClaudeOpus5_6)
        .max_tokens(1024)
        .messages([MessageParam::user("Hello, Claude")])
        .build();
    let message = client.messages().create(params).await?;
    println!("{}", message.text());
    Ok(())
}
```